**I thought structured outputs and streaming were mutually exclusive. Do I have to give up streaming to get typed objects from the Claude Java SDK?**

You can keep streaming, since structured outputs work with it. The response arrives across stream events, so the one requirement is that you accumulate the full response before deserializing the JSON.

The Claude Java SDK handles this in two steps. First, use `MessageAccumulator` to collect the JSON strings from the stream. Once everything has been accumulated, call `MessageAccumulator.message(Class<T>)` with your schema class. That call converts the accumulated `Message` into a `StructuredMessage`, which deserializes the JSON into your Java class automatically. Your typed object becomes available after accumulation is complete.